A project coordinator tries to save a planning document through Claude's Zoom connection. The call seems to finish without a protocol error, but the result contains this text:

```
Upstream API returned error status code: 400 ... "message":"invalid param"
```

The partner-built Zoom plugin's MCP error reference warns about this pattern. Some tool calls succeed at the MCP (Model Context Protocol) layer but surface a downstream Zoom API validation error in the result payload. Its example is the tool `create_file_with_content`, which can return this `400` when a parameter value is invalid, such as a bogus `parent_id`.

The fix is to correct the argument value and retry. The coordinator checks what was passed, finds a `parent_id` she had typed from memory, replaces it with the real one and runs the call again.